# In-app Entra ID sign-in for Claude Code on Microsoft Foundry

The Enterprise Admin Console can administer Claude Code in the terminal and in VS Code. A developer who signs in to the organization from Claude Code sends model requests to the provider on the console's **Connection** page. When that page shows **Foundry** with **Interactive sign-in**, the organization uses in-app Entra ID sign-in.

Claude Code signs developers in this way from version 2.1.345. A developer on an earlier version needs their own Azure credentials, or a Microsoft Foundry key if **Azure AI Foundry base URL** is empty.

Each developer uses a Microsoft Entra ID account that has access to the organization's Microsoft Foundry resource. Both the terminal and the browser must reach `login.microsoftonline.com`. The browser must also reach `microsoft.com` when **Entra ID sign-in flow** is `device-code` or empty.

The same field decides what the administrator has to register. With `device-code` or an empty value, nothing more is registered, but the app registration needs **Allow public client flows**, as it does for Claude Desktop. With `browser`, Claude Code uses `http://127.0.0.1/callback`, the redirect URI already registered for Claude Desktop, so again there is nothing to add.

The `broker` value is the exception. Claude Code 2.1.345 and later signs developers in only after the administrator allows browser sign-in in place of the broker. That step is optional and needs a redirect URI that ends in `/gateway-sign-in/callback`. Until browser sign-in is allowed, each developer still needs their own Azure credentials, as on earlier versions. The same rule holds when **Workforce Identity sign-in flow** is `broker`, where developers need their own Google Cloud credentials.